**Manual Reader Testing in doc-coauthoring**

Manual Reader Testing is the fallback that Anthropic's doc-coauthoring skill uses when Claude has no access to sub-agents, for example in the claude.ai web interface. The user runs the test in three steps. They open a fresh Claude conversation at https://claude.ai, then paste or share the document content, or provide the link if they use a shared doc platform with connectors enabled. Finally they ask this new instance, called Reader Claude, the 5-10 reader questions generated beforehand.